Closing the browser tab feels risky to the admin at a commercial printing company. She has just labeled each Claude organization, including the one behind an employee quote-drafting tool, and the next screen presents an agreement that her company chose not to take on today. She wants an exit that leaves her answers intact.

On Claude Platform, the Verification Portal (Anthropic's site for applying to programs) has a button for declining the terms of Enterprise Frontier Safeguards (EFS, in beta): **Finish without terms**. When that button isn't on the screen, **Cancel** is the one to click. Either button keeps the use that she marked for each organization.

Eligible organizations marked **Internal use** still get the data retention exemption, which covers supported models that require data retention under existing Legacy zero data retention. Neither button creates a new organization, and the terms can be accepted later.